Changing direction on a piece of work is a matter of editing a document as long as no code has been generated yet. A team that wants design review to happen at that early point can have the tool enforce it: Claude gets to read the repository, but it cannot edit files before the engineer has accepted its plan. In Claude Code, this read-first behavior is called plan mode.